A branch called `autofix/<short-id>` is what gets pushed after a Sentry error has been read, reproduced and fixed in the Sentry autofix quickstart from anthropics/claude-quickstarts. Information about the error comes through the Sentry MCP tools `get_sentry_resource`, `search_*` and `analyze_issue_with_seer`, which supply the issue and Seer's root cause analysis. Work on the code uses bash, read, edit and grep. The agent holding both sets of tools is the quickstart's issue fixer, an Opus model that runs in a Claude Managed Agents session.